**Our security team asked me where they can review what Claude Tag has been doing. Is there one log, or several?**

There are several. Claude Tag activity can be audited in five places:

1. The Activity page in admin settings, which has tabs for scheduled work, memory and network events.
2. The memory files for each workspace, and for each channel that has memory of its own, which show what Claude has saved.
3. The attribution on each action Claude takes in a connected tool.
4. The audit logs of each connected service, where Claude's actions appear under the service account you provisioned.
5. Session transcripts, which you read through the Compliance API on the Enterprise plan.

The Activity page opens for Owners of your Claude organization, so check who on the security team holds that role.